A hand-written list derived from a generated type can fall out of step when the API spec changes. If the compiler or type checker already verifies the list, no test is needed. Otherwise a test can compare the two, fail on a mismatch and say which hand-written code needs updating, without asserting any behavior. The `CLAUDE.md` of anthropic-sdk-rust calls this a tripwire test. It treats tripwires as a stopgap, since the goal is for the generator to emit anything that depends on generated output, after which each tripwire is removed.